**Q: Do I really have to type the plugin prefix every time to find a plugin's skill in Claude Code? Ours is called `myplugin:deploy-app` and I never remember the first part.**

You can skip the prefix while searching. In Claude Code's command completion, a skill that comes from a plugin also matches on its bare name, meaning the part after the colon. So this is enough to find `myplugin:deploy-app`:

```
/deploy
```

When you insert the match, Claude Code fills in the complete name for you, and your prompt ends up containing:

```
/myplugin:deploy-app
```

You only need to recall how the skill's own name begins. The text that lands in the prompt is the full name with the plugin prefix attached.